etoro Edge is etoro's desktop platform for active traders, and it lets those traders report bugs from inside the platform. Anthropic's etoro case study says that most fixes land within a day. Edge also follows up: when a fix goes live, it asks the trader whether the fix worked, and nearly all say yes.